**Env var set under `env` in `.claude/settings.json` is missing when a project cloud thread runs shell commands. Claude Code bug?**

It's by design. In Claude Code Projects (public beta), cloud threads don't apply the `env` setting from a repository's `.claude/settings.json`, even though they clone the repository that contains it.

To give shell commands an environment variable, set it in the cloud environment. Every new cloud thread starts in the project's cloud environment, which determines the environment variables that threads have. You pick the environment in **Project settings > Environment**, and cloud threads use a default environment until you do.